# Questions and Answers About Moni's Work at Lotte Homeshopping

Moni is the Claude-powered assistant that Lotte Homeshopping, a Korean home shopping operator, offers to its product partners for quality assurance (QA) matters. The answers below draw on Anthropic's case study of the company.

**What does Moni use Claude for?**
Claude analyzes and interprets guidance documents and test reports automatically, and it gives consistent QA guidelines and responses in every partner interaction. Moni also takes on routine inquiries that once needed human specialists, and it is available 24/7.

**How much traffic does it handle?**
The case study puts the volume at an average of 53 partner questions per day.

**Did the workload on QA staff change?**
Yes, by the case study's account. Partner inquiries to QA staff fell by 30-40%, and the automation left the team free to focus on complex cases.

**What did partners report?**
A survey of fashion partners showed reduced product launch timelines and increased satisfaction following Moni's introduction.

**Does the system check regulatory requirements?**
When the case study was written, Lotte Homeshopping was still integrating automated verification systems for regulatory requirements. The example given was KC certification, Korea's product safety standard. The case study describes this as work underway, while Moni's current duties at that point were partner inquiries and test validation.